On Claude in Microsoft Foundry, the value expected in `model` (`Model` for C# and Go) is the name of a deployment, which can differ from the model ID if you chose a custom name. The Foundry portal is where you verify that such a deployment is present and properly configured. Correcting the value and inspecting the deployment are the two steps for clearing an `Invalid model parameter` error.